**Q: What exactly does a code grader check when evaluating Claude-generated code?**

It covers two criteria. The first is Format: the response should contain only the requested code type, such as Python, JSON or Regex, with no explanations around it. The second is Valid Syntax: the generated code should actually parse correctly as the intended language.

A code grader is the part of a prompt evaluation where a program, instead of a model, scores the output. If a test case asks Claude for a JSON object, the code grader's concern is whether the reply is only JSON and whether that JSON parses. Whether the object matches what the task asked for is a separate criterion, Task Following, which belongs to a model grader.